`client.messages.create` is called on each chat turn of `InstantCompactingChatSession`, the class in the Claude Cookbook's "Session memory compaction" recipe for the Anthropic Python SDK. The request uses `MODEL` (`claude-sonnet-4-6` in the recipe), `max_tokens=3500` and the session's system message. The history first passes through the recipe's `add_cache_control` helper, which places `cache_control` on the last user message for prompt caching. The reply text is then appended as the assistant message.

```python
response = client.messages.create(
    model=MODEL,
    max_tokens=3500,
    system=self.system_message,
    messages=add_cache_control(self.messages),
)
assistant_message = response.content[0].text
self.messages.append({"role": "assistant", "content": assistant_message})
```